**What to say to an executor that has not consulted the advisor**

To prompt an executor model that is under-using Claude Platform's advisor tool (beta; it gives the executor access to a stronger advisor model), Anthropic's example sends this user message: "You have not consulted the advisor yet. If the task has a non-obvious design decision or a failure mode you haven't ruled out, call advisor now before committing to an approach." The wording ties the call to two conditions, a non-obvious design decision or an open failure mode. In the Python nudge loop, the constant holding it is `NUDGE_TEXT`.